# Worked example: counting thinking tokens per turn on the Claude API

A developer runs an inventory agent in Python with `thinking={"type": "adaptive", "display": "summarized"}`. The agent prints short summaries of Claude's reasoning, and the developer wants to know what that reasoning cost. The summaries can't answer this. The numbers live in each response's `usage` object:

- `response.usage.output_tokens` is the response's total output.
- `response.usage.output_tokens_details.thinking_tokens` is the portion spent on thinking.

A turn is everything Claude does to answer one user question. In a tool loop it can take several requests: looking up a product, then its supplier, then answering is three requests but one assistant turn. The counters therefore reset at the start of the question and grow with every request.

```python
output = thinking = 0
# Inside the tool loop, after each client.messages.create(...) call:
output += response.usage.output_tokens
if details := response.usage.output_tokens_details:
    thinking += details.thinking_tokens
# After the loop ends:
print(f"Turn: {output} output tokens, {thinking} for thinking")
```

The `if` reads `thinking_tokens` only when the details are present. One run on Claude Opus 5.5, with a question and a follow-up, gave these lines:

```text
Turn: 595 output tokens, 99 for thinking
Turn: 733 output tokens, 148 for thinking
```

Read the first line as 99 out of 595. Thinking is already counted inside the output figure, so the turn produced 595 tokens, not 694, and 496 of them were something other than thinking. The same thinking also comes back as input on the requests that follow it.